More than 400 home care agencies ("400+" in Anthropic's wording) are served by one AI-powered platform that began as a founder's personal mission. That founder is Victor Hunt, and the platform is Zingage, where he is co-founder and CEO. The account of its origin comes from Anthropic's description of a webinar in which Hunt is a featured speaker.